A HubSpot account can define its own labels for the links between two CRM object types. Creating, renaming and deleting such a label use `POST`, `PUT` and `DELETE` respectively on the v4 labels path shown below. A request that links records with a custom label marks it as `USER_DEFINED`, while one that uses a built-in type marks it as `HUBSPOT_DEFINED`. The field holding that value is `associationCategory`, described in the HubSpot plugin of Anthropic's `claude-tag-plugins` repository.

```
POST / PUT / DELETE /crm/v4/associations/{from}/{to}/labels
```